Two branches of a greeting-card generator send identical prompts to the same Claude model, yet the finance spreadsheet shows one costing a tenth more. The only difference in the code is a setting for where the model runs.

That setting is the inference geography, and Claude Platform on AWS, the Anthropic-operated platform billed through AWS Marketplace, supports two. With US, inference stays within US data centers and a 1.1x pricing multiplier applies. With Global, inference can route to any Anthropic-operated data center worldwide at standard pricing. Usage that costs $100 under Global therefore costs $110 under US.

The pricier branch sends `inference_geo="us"`. If the product has no reason to keep inference in the US, the developer can use `global` and pay standard rates. The `inference_geo` parameter is supported on Claude 4.6 and later models, and requests that include it on earlier models return a 400 error.